**Claude picked my weather-lookup tool. How do I find out what it wants, and how do I hand the answer back?**

Look in the Claude API response for a `tool_use` block. When Claude calls a user-defined tool (one whose schema you wrote and whose code you run), that block carries the tool name and a JSON object of arguments.

Your application takes it from there. Extract the arguments, then run the operation. For a weather lookup that is probably an HTTP call, while other tools might perform a database query or a file write. Put the output in a `tool_result` block and send it on the next request. Claude sees the weather data only once that follow-up request delivers it.